**If I create five more workspaces, does each one get a fresh allowance of Claude API limits?**

No. The limits that the service configures are enforced by the Claude API at the organization level, so they cover your organization as a whole and aren't granted again for each workspace. Five new workspaces would all still sit under the same organization limits.

What you do get at the workspace level is control of your own. Alongside the service-configured limits, you can set user-configurable limits for your organization's workspaces. For example, you could put a limit on a workspace used for experiments while the organization-level limits keep applying to everything the organization sends.